Twenty minutes after raising a workspace's request cap by script, the on-call engineer for a car-rental booking assistant sees traffic still held to the old number and suspects the call failed.

The delay is expected. When the Rate Limits API, part of the Claude Admin API, changes a workspace's rate limits through `POST /v1/organizations/workspaces/{workspace_id}/rate_limits/{rate_limit_id}`, the new values take effect within about an hour. Until then, the workspace's requests remain limited by the previous values. A successful response shows the updated overrides, but enforcement can still be using the old ones.

The engineer's runbook should therefore schedule a limit change at least about an hour before the booking rush it is meant for. One platform exception applies: on Claude Platform on AWS, setting workspace rate limits is not available.